**Q: Ruby, older Anthropic SDK, Amazon Bedrock `bedrock-runtime`. What's my equivalent of `extra_body` for the user profile ID?**

Use `request_options: {extra_body: {...}}` and put `user_profile_id` inside it. On an earlier SDK version, this manual step gets the request attributed to your end customer. For teammates in other languages, the counterparts of `extra_body` are `extraBodyParams` in PHP, `.putAdditionalBodyProperty()` in Java, `option.WithJSONSet()` in Go, and `.extra_field()` in Rust.

Add that one field and leave the rest of the body as it is. The SDK builds the URL from the body's `model` and, if you stream, from `stream: true`, so those values have to stay. Skip the ID for Claude Opus 4.1, since a request that carries it can fail with a `400`, and skip it in batch inference jobs.